**Fitting an MCP widget to its container and device**

An MCP app widget, an interactive UI shown inline in chat, has three layout concerns: sizing without hard-coded pixel values, turning hover-only controls into taps (via `pointerdown`) on touch devices, and leaving padding for notches or the composer overlay. The messaging reference in Anthropic's `build-mcp-app` skill (`mcp-server-dev` plugin) ties each concern to a field of the `@modelcontextprotocol/ext-apps` host context. Size comes from `containerDimensions.{maxHeight,width}`, touch support from `deviceCapabilities.touch`, and the padding from `safeAreaInsets`.